**How do I upload a PDF from disk with the Anthropic Java SDK?**

*First time doing this. I have a PDF on my machine and an `AnthropicClient` called `client`. What type does the upload method expect?*

The Anthropic Java SDK accepts files through the `MultipartField` class in `com.anthropic.core`. Open the path as an `InputStream`, wrap it in a `MultipartField` with its content type, and set that on `FileUploadParams`. Calling `client.files().upload(params)` returns a `FileMetadata` object. Both `FileUploadParams` and `FileMetadata` come from `com.anthropic.models.files`.

```java
import com.anthropic.core.MultipartField;
import com.anthropic.models.files.FileMetadata;
import com.anthropic.models.files.FileUploadParams;
import java.io.InputStream;
import java.nio.file.Files;
import java.nio.file.Paths;

FileUploadParams params = FileUploadParams.builder()
    .file(
        MultipartField.<InputStream>builder()
            .value(Files.newInputStream(Paths.get("/path/to/file.pdf")))
            .contentType("application/pdf")
            .build()
    )
    .build();

FileMetadata fileMetadata = client.files().upload(params);
```